A backend engineer at a staffing company likes strict validation, so his parser rejects any phone event carrying a field he didn't declare. One morning a batch of events is refused because each holds an extra flag.

The Smart Embed Event Contract, part of the phone skill in the Zoom plugin for Claude, anticipates this case. It notes that additional flags can appear in Zoom Smart Embed events, and gives `enableAutoLog` behavior fields as an example. Its advice under security and resilience is: "Keep a permissive parser for new optional fields."

A permissive parser accepts an event even when it contains optional fields the code doesn't recognize. He can go on reading the fields his logic uses, such as `callId` or `event.id`, and change the validator so that an unfamiliar optional flag no longer causes a rejection.